**Reading the threshold of a new org-level spend limit**

A value of `50000` in the `limit_usd` field of a Claude Compliance API spend limit creation record means $500, because that threshold is expressed in USD cents rather than dollars. What happens on reaching the limit, either `notify_only` or `notify_and_pause`, is reported next to it in `limit_action`. Either field can be absent or null. They belong to the activity that `GET /v1/compliance/activities` returns when an org-level fixed-dollar spend limit is created, `platform_spend_limit_created`.